**Q: I'm new to this and just cloned anthropics/claude-quickstarts. The Browser Toolset Quickstart has several scripts. What does each do, and which should I open first?**

Open `run.py` (Python) or `run.ts` (TypeScript) first. The Browser Toolset Quickstart has three pairs of files, one file per language in each pair:

- `run.py` / `run.ts` is the quickstart itself. It builds the example driver, hands it to the SDK's tool runner and prints the model's messages.
- `exercise.py` / `exercise.ts` drives the same toolset without a model. It sends the calls a model would send against a local page and prints what the model would see.
- `cdp_browser.py` / `cdp-browser.ts` is the example driver, a subclass of the SDK's abstract browser toolset that controls one Chromium tab over raw Chrome DevTools Protocol.